An admin may take a bundle off a Slack channel and find that Claude still has some access in that channel. The remaining access comes from bundles on the channel's workspace or on the **Slack** page, which continue to apply. Claude Tag stacks bundles downward through three levels called scopes (**Slack**, workspace, channel), and the same stacking works in reverse: a channel-level removal strips only what was added at the channel level.